**Symptom: the BAA was accepted, but no email arrived**

*Applies to:* Claude Models on Google Cloud (Anthropic managed), the Anthropic-run Claude API reached through a Google Cloud project, after an administrator accepts Anthropic's Business Associate Agreement (BAA) to enable HIPAA readiness.

**Cause 1: you're checking the wrong inbox.** The acceptance record goes to the email address entered during account setup, which may differ from the address of the person who accepted.

**Cause 2: the second address was never added.** One additional recipient is allowed. It has to be in the same domain as the setup address and has to be entered before acceptance. When the setup address belongs to a public email provider, no second address can be added.

**Cause 3: a workspace has a customer-managed encryption key (CMEK).** If any workspace has one, Anthropic might not email the record. On this offering CMEK uses Google Cloud KMS keys. A key gets there in stages: your Anthropic account representative turns CMEK on for the organization, and your team then creates, adds, verifies, and attaches the key. Ask whoever did that work. The fix is to download the BAA from the **HIPAA compliance** card in the Claude Console.

**What won't work:** switching HIPAA readiness off and accepting again. The configuration is permanent once enabled, applies to the entire organization, and can't be disabled by an administrator.

**For any additional organization:** HIPAA readiness isn't inherited from another Anthropic organization. Before enabling it there, review the feature eligibility table, what HIPAA readiness does not cover, and the HIPAA Implementation Guide, which lists requirements and covered features.